Anthropic's AI-native SDLC playbook (August 21, 2026) addresses the governance of parallel Claude Code sessions with a short argument: more sessions mean more output, so the controls have to come from configuration in the repo. Hooks, which are deterministic controls that run on each matching action, and permission settings stored there apply to all sessions. The playbook adds that what a session does is logged and attributed to the engineer who ran it.